**Keeping, resetting or replacing multiagent values in Managed Agents**

There are three outcomes to plan for when editing an agent's orchestration settings in the Claude Managed Agents beta. To keep a stored value, omit the setting or field. To return it and all of its contents to defaults, send `null`. To change which agents are listed, send the full list you want, because it overwrites the old one: adding a third agent means sending all three in `predefined_agents`. These rules hold for updates in which the `multiagent` block stays on the `multiagent_20261001` type, which Amazon Bedrock doesn't support.